**Telling a quiet drain from a mid-snapshot one in Claude Code**

To find out whether a Claude Code self-hosted runner was shutting down quietly or was still mid-snapshot, check its log at two moments: the start of the drain and any forced exit. At each of those points the runner records the number of `post-session` hooks that have not yet finished. The drain is the runner's graceful shutdown sequence. This logging belongs to runners in self-hosted environments, offered to Team and Enterprise plans as a public beta.